The `token` parameter is what a revocation request carries when signing in with Claude, which is a Beta Service. The alternatives don't apply: a sign-in has no user profile, and no `connection_id` comes back in its token response. For a public client, meaning a client that sends no client assertion, the request consists of `client_id` and `token` and nothing more. Should a public client send `connection_id` or `user_profile_id`, the revocation endpoint answers with `unauthorized_client`, and the fix is to send `token`.